`org:admin` missing from a login or federation profile makes service account and federation resources invisible to Anthropic's beta Terraform provider (`anthropics/anthropic`) on the Claude API. A plan, apply or destroy that reaches one of them stops with an error, and the resources remain in state. They may well still exist, so `terraform state rm` should not be used to clear the error. Instead, give the provider block that manages them an `org:admin` credential and plan again. Any resources that are truly gone then appear as proposed creations.